The model menu in Claude for Outlook, Anthropic's Outlook add-in, is where a user picks a model after signing in with a Claude account and connecting directly to Anthropic. Its contents depend on the user's plan and on the organization's settings. A different rule covers connections through a third-party platform, such as Amazon Bedrock, Vertex AI, Microsoft Foundry, or an LLM gateway. There the add-in supports Claude Opus 4.7 and later and Claude Sonnet 5 and later. Earlier model generations are not available in Outlook on those platforms.